**How do I know when to stop editing the prompt for cost?**

*Third round of trimming our Claude app's prompt, still no savings on the eval. I keep thinking one more pass will do it. What's a sane stopping rule?*

Set the rule before the cleanup round starts. In an eval-driven cost search, you pre-register a falsifier, a written condition that would show the idea is wrong. The form is: "if the cleaned prompt does not come in under a named cost bar, the prompt lever is exhausted here, say so." Name the actual cost bar in advance, run the round, and compare. If the cleaned prompt misses the bar, you close the prompt lever and record that as a finding. Without the falsifier, a no-win round invites another set of edits against the same wall.